**Browser use on Azure-hosted Foundry: what's the model list?**

Seven models qualify on Microsoft Foundry (hosted on Azure), all through the Messages API:

| Family | Models |
| --- | --- |
| Opus | Claude Opus 5.5, Claude Opus 5, Claude Opus 4.8 |
| Sonnet | Claude Sonnet 5.6, Claude Sonnet 5.5, Claude Sonnet 5 |
| Haiku | Claude Haiku 5.5 |

The browser use tool is the client toolset declared as `browser_toolset_20260801`. Claude uses it to navigate, read, and interact with webpages, and your application executes each call in its own browser. This table applies to the Azure-hosted option only, because Microsoft Foundry (hosted on Anthropic) supports the tool on a longer list of models.